# How to Check Which Scopes a Zoom Access Token Carries

Zoom OAuth uses scopes, strings such as `meeting:read`, to limit what an access token may do through the API. The partner-built Zoom plugin in Anthropic's knowledge-work-plugins GitHub repository, a Claude plugin for planning, building and debugging Zoom integrations, includes an OAuth scopes-architecture guide that describes three ways to see a token's scopes.

**With Server-to-Server (S2S) OAuth, read the token response.** The scopes come back alongside the access token as one string, with spaces between the entries:

```javascript
const { access_token, scope } = tokenResponse.data;
console.log('Scopes:', scope); // "meeting:read user:read recording:write"
```

**With User OAuth, read the result of the token exchange.** The granted scopes arrive in the same `scope` field. Splitting the string on spaces produces an array with one scope per element:

```javascript
const { access_token, scope } = tokenResponse.data;
console.log('Granted scopes:', scope.split(' ')); // ['meeting:read', 'user:read', ...]
```

**To ask the API, send the token as a bearer credential.** The guide gives this command for getting a token's scopes, where `{access_token}` stands for the token being checked:

```bash
curl -H "Authorization: Bearer {access_token}" \
  https://zoom.us/oauth/token
```

These checks are relevant to Zoom error 4711, a scope mismatch. The guide attributes that error to a token whose scopes do not include the one an endpoint requires, as when a token holding `meeting:read` is used on an endpoint that needs `meeting:write`.